Meetings, notes, chat threads and documents can all feed a single synthesized response when a user asks a question in ordinary, natural language. The capability is titled "Ask in plain language" and is the first of four that appear under "What you can do" on a Claude Marketplace listing. That listing belongs to Zoom Agentic Search, which works within Claude.